`OIS100MI_SearchHead_LimitedOutput` is the Infor M3 call that the Claude for Manufacturing plugin uses to read sales orders, the counterpart of the `salesorder` record in Oracle NetSuite. Shipped lines are read separately, with two other M3 calls: `MWS411MI_LstDelLnByOrd` and `DRS100MI_LstShipment`. In NetSuite, the plugin reads the same shipped lines from the `itemfulfillment` record.